# Code review: a cache pre-warm call that real traffic never hits

This Python function was meant to load a system prompt into the Claude prompt cache at startup, using a Messages API request with `max_tokens=0`:

```python
def prewarm_cache() -> None:
    client.messages.create(
        model="claude-opus-5-6",
        max_tokens=0,
        cache_control={"type": "ephemeral"},
        system=SYSTEM_TEXT,
        messages=[{"role": "user", "content": "warmup"}],
    )
```

**Blocking: the breakpoint lands on the placeholder.** A top-level `cache_control` turns on automatic caching, which puts the breakpoint on the last block. Here that block is the `"warmup"` message, so the entry is keyed to text that the follow-up request does not contain, and the follow-up misses. Pre-warming needs an explicit breakpoint on the last block that the real request shares, typically the system prompt or tool definitions.

```python
prewarm = client.messages.create(
    model="claude-opus-5-6",
    max_tokens=0,
    system=[
        {
            "type": "text",
            "text": SYSTEM_TEXT,
            "cache_control": {"type": "ephemeral"},
        }
    ],
    messages=[{"role": "user", "content": "warmup"}],
)
```

The corrected call returns `stop_reason` `"max_tokens"` and `content` `[]`.

**Check before merging: matching configuration.** The thinking configuration and `output_config.effort` are rendered into the prompt. Compare this call with the production request and use the same values in both, since a mismatch can store an entry that user requests never match.

**No change needed: the placeholder text.** The author asked whether `"warmup"` is a reserved word. It is not. The message can hold any string with non-whitespace content, and although it is read into the model, no reply to it is produced.